**Finishing the job: the audit after Claude Tag goes off by default**

Turning off the organization's Slack default leaves Claude's stored settings to deal with. A workspace or channel that stores `enabled` as `true` has its own value, so the procedure for limiting Claude to approved channels closes with an audit through the Claude Tag API (beta, Claude Enterprise only).

*Before the audit,* confirm the following:

- Claude is already on in the approved channels, since the procedure turns it off in channels in use.
- An organization owner turned off Claude Tag read-only mode, if it was on.
- The owner then turned off **Enable Claude Tag in Slack** on the **Slack** page of Claude Tag settings in claude.ai.
- The owner then turned read-only mode on, so that people can't turn Claude on by hand.

*During the audit,* go through every channel and workspace. Clear `enabled` on each workspace that stores `true` and on each unapproved channel that stores `true`. Approved channels keep their `true`. In Python, `None` sends the `null` that clears a setting:

```python
import anthropic

client = anthropic.Anthropic()
tag = client.beta.organization.claude_tag

tag.slack_workspaces.update(
    "slws_011CZkZnWa7xPc3uJfZe5LgT",
    settings={"enabled": None},
)
tag.slack_channels.update(
    "slch_011CZkZmRt4vNq8sHbYw2KdX",
    settings={"enabled": None},
)
```

These calls work under read-only mode, which doesn't block API requests.

*After the audit,* the cleared workspaces and channels inherit the off default. The procedure is run once: a member may still invite Claude to another public channel, but that channel inherits the default and Claude stays off there.